**Would a 2000×1500 photo fit Claude's budget as it is?**

*I'm fairly new to vision work. My camera exports 2000×1500, and I can't tell what decides whether Claude shrinks it.*

Usually the visual token limit decides. Claude counts one visual token per 28×28 pixel patch, rounding each side up: `⌈width / 28⌉ × ⌈height / 28⌉`. The result must stay within 1,568 tokens on a standard-resolution-tier model or 4,784 on a high-resolution-tier model.

Your photo costs 72 × 54 = 3,888 tokens. A standard-tier model resizes it. A high-resolution-tier model keeps it, since 3,888 is under 4,784 and both sides are under that tier's 2,576 px edge limit. For nearly all photos and screenshots, this token limit sets the final size; the edge limit takes over only for elongated images.